**Large internal tool libraries and Claude**

A team may have hundreds or thousands of tools spread over internal APIs, database operations, internal systems and third-party integrations, and it may be unable to spend Claude's context window on all of their definitions. Teams with large tool ecosystems and a critical need for context efficiency already handle this in production by letting Claude discover tools on demand. The pattern they use is semantic tool search, which the Claude Cookbook teaches in Python in "Tool search with embeddings".